**An error handler that blamed the wrong tool**

A newsroom's fact-checking service logs "screen control version mismatch" whenever a Claude API error contains `does not support tool types`. The developer wrote that rule after seeing Claude Opus 5.5 reject a computer use tool version:

```text
'claude-opus-5-5' does not support tool types: computer_20251124.
```

Now the label shows up for a job that never touches a screen. The rule is too narrow. The Claude API returns this same 400 `invalid_request_error` message for any Anthropic-defined tool type that the chosen model doesn't support, and computer use is only one case.

The message holds what the handler needs. The rejected type appears after `does not support tool types:`, and the types that the model accepts are listed after `Did you mean one of`. He changes the handler to log the full message and picks a replacement type from that list.